**Q: I plan to open Datadog incidents from a script. They're v2 endpoints, so the request format is settled, yes?**

Don't count on that. The endpoint reference in the datadog-api skill of Anthropic's claude-tag-plugins repository warns that the incident endpoints under `/api/v2/incidents` are unstable/beta and that their shapes may shift. With that caveat, an incident is created with `POST /api/v2/incidents` and a body of this shape:

```
{"data":{"type":"incidents","attributes":{"title","customer_impacted":false,"fields":{"severity":{"type":"dropdown","value":"SEV-3"}}}}}
```

Severity sits under `fields` as a `dropdown` with a value such as `SEV-3`. Once the incident exists, `PATCH /api/v2/incidents/{id}` updates its fields and handles state transitions.